**Q: A user report just landed in our Slack feedback channel and nobody knows if it's really a bug. How should I phrase it for Claude Tag?**

Ask in the channel where the report arrived, name the GitHub repository, and give Claude a deliverable for each outcome:

```text
@Claude a user reports that exports drop rows with empty dates. In acme/data-pipeline, is that a bug or intended behavior? If it's a bug, open a draft PR with a fix; if it's intended, explain here what the code does.
```

Claude investigates the repository, then either opens a draft fix or explains the behavior. Requesting both branches means the thread gets an answer even when the code is working as intended. An admin must have granted the repository to that channel.